**Splitting an inventory by who controls access**

An admin tool for Claude Enterprise may need to separate plugins governed by installation settings from plugins governed by shares. The first group belongs to the organization and can be managed through the Plugins API, although uploads and deletes are refused when the plugin's marketplace (the container holding it) syncs from a Git repository. The second group is kept by individual members in their personal marketplaces. A single field draws the line: `owner.type`, which reads `organization` for the first group and `user` for the second.